**The rule that matters most in the OEE reference**

The `daily-production-report` skill in Anthropic's Claude for Manufacturing plugin names one rule as the one that matters most: never substitute 1.0 for a missing OEE component. If availability, performance or quality cannot be computed, Claude is told to report the components it has and say the composite is unavailable. The rule is the plugin's shared `absent-is-not-zero.md` guidance applied to the most-watched number in the plant, where the mistake fails in the flattering direction.